Thinking a fresh terminal window would isolate her admin session, a developer of insurance quoting software signed in there like this:

```bash
ant auth login --profile admin --admin
```

The window isolates only part of it. That command also makes `admin` the active profile of the `ant` CLI, Claude Platform's command-line tool, and her other shells use the active profile too. Until she switches back, any client in those shells that relies on the active profile, including `ant` itself, can run as an admin with the organization-wide `org:admin` scope.

The exported token behaves differently. In the shell where she unset `ANTHROPIC_API_KEY` and exported `ANTHROPIC_AUTH_TOKEN`, the SDK and the `ant` CLI send that token on every call, whichever profile is active. Cleanup therefore has two parts: reactivate the earlier profile, for example with `ant profile activate default`, and close the admin shell or unset the token there.